**Worked example: an eviction answer when local rules were never loaded**

A student in a housing clinic uses the legal-clinic plugin from Anthropic's claude-for-legal repository and runs:

```
/legal-clinic:draft eviction-answer
```

Suppose the supervisor's guide sets `pedagogy_posture` to `assist`, the mode in which the skill produces the work product and flags items for review. Suppose too that the clinic's CLAUDE.md configuration names a state and court, that no local rules were ingested at cold-start, and that the clinic uses configurable flags for supervision.

**Caption.** With ingested local rules, the skill would have Claude follow them. Here there are none, so the state default applies, along with `[VERIFY CAPTION: local rules not loaded — confirm format against [Court]'s current rules]`.

**Service and local quirks.** The jurisdiction step also addresses who is served, how and by when, plus page limits, font requirements and standing orders. Whatever was not ingested is flagged.

**Body.** The skill directs Claude to work from the clinic's practice-area template and fill only what the case facts support. A gap in the notes stays an explicit placeholder and is never filled with plausible-sounding invention. Each legal assertion is marked as a hypothesis for the student to verify, since the draft guarantees no conclusion.

**Routing.** If the eviction answer is one of the clinic's flag triggers, as court filings usually are, the output includes "CHECK WITH [PROFESSOR] BEFORE FILING". A clinic with a formal queue would instead send the draft to the queue and show "queued for [Professor]". A lighter-touch clinic would apply the standard safeguard label and add no gate, though the filing would still reach the professor before it is filed.